# An Onboarding Conversation About the Claude Compliance API

A new engineer has been asked to compare Claude Enterprise group membership with the company's identity records, and she talks it through with a colleague.

**She:** Which part of the platform gives me groups and their members?

**He:** The directory endpoints of the Compliance API. They return linked organizations, users, roles, and groups, both role-based access control groups and SCIM-provisioned ones, along with members. Reconciling against an external system of record is one of their intended uses, next to eDiscovery user lists and reporting dashboards.

**She:** I already have a key that starts with `sk-ant-admin01-`.

**He:** That is an Admin API key, and these endpoints return 403 Forbidden for it. You need a Compliance Access Key, which starts with `sk-ant-api01-`. Create it in claude.ai. If our parent organization is enrolled in Centralized Management, admin.claude.com is the place to create it.

**She:** Do I need one key for each linked organization?

**He:** No. When the key covers the parent, it reads from every linked organization underneath. List organizations shows all that the key covers, sorted by `created_at` ascending.

**She:** And if the set of organizations changes later?

**He:** Call List organizations again on a schedule, and follow `next_page` through all pages each time. The Activity Feed also reports membership events under four activity types: `org_deletion_requested`, `org_deleted_via_bulk`, `org_parent_join_proposal_created`, and `org_join_proposal_decided`.